An auction house drafts lot descriptions with Claude, and its developer has a test set that scores them. She wants tuning to proceed without approving every step, yet she would like a report after a handful of attempts so she can decide whether to go on.

The `/claude-api hillclimb` loop, which edits the app and reruns the eval each round, offers three answers:

- **Until plateau**, the recommended option, continues until the target stops improving or a guardrail metric regresses outside noise, then reports.
- **One round at a time** proposes, runs, reports and asks again, for someone who wants to steer each change.
- **N rounds** runs the number she types, reports and asks whether to continue.

Typing 4 for N suits her. Her choice sets the stopping condition and the check-in cadence together, and the loop runs autonomously between check-ins.